**The default model in Claude Code**

The default model in Claude Code, the one in use before you pick another, is not the same for everyone. Two things decide it: the way you signed in (a Claude Enterprise seat or an API key) and your organization's settings. Running `/model` shows which model is in use, along with the other models your account can switch to.